**Secret manager: where secrets go and what a failed deletion leaves**

The secret manager feature, optional on a self-hosted Claude Managed Agents server, places the secrets of new vault credentials in your own secret manager instead of the server's database. It brings one cleanup task. When deletion in the secret manager fails, the request to archive or delete the vault or credential still succeeds. To catch this, check the server's log for a failed removal that carries the credential's ID, and then delete that secret yourself.